# The Zoom Contact Center SDK for Android: manager, services and campaigns

The Zoom plugin is a partner-built Claude plugin for planning, building and debugging Zoom integrations. It is published in Anthropic's GitHub repository anthropics/knowledge-work-plugins. One of its skills, named `contact-center/android`, is stored at `partner-built/zoom-plugin/skills/contact-center/android/SKILL.md` and deals with a single product: the Zoom Contact Center SDK for Android.

The skill describes its own scope as native Android work of several kinds. It applies to integrations for chat, video, ZVA and scheduled callback, and it also covers campaign mode, the lifecycle of services, and rejoin handling.

At the top of the SDK's surface sits a manager called `ZoomCCInterface`. Alongside it, the skill lists four channel services, each reached through its own getter:

```
getZoomCCChatService()
getZoomCCVideoService()
getZoomCCZVAService()
getZoomCCScheduledCallbackService()
```

These four getters correspond to the four integration types in the skill's scope. Chat has `getZoomCCChatService()`, video has `getZoomCCVideoService()`, ZVA has `getZoomCCZVAService()`, and scheduled callback has `getZoomCCScheduledCallbackService()`.

Campaigns appear separately in the skill's summary of the SDK. They are not one of the four listed channel services. The SDK instead supports them through two pieces: a web campaign service and campaign metadata.

The surface as the skill summarizes it therefore has three parts: `ZoomCCInterface` as the SDK manager, the four channel services, and campaign support built on the web campaign service and campaign metadata.